A chief investment officer has five minutes before a committee call and needs to know whether a swap curve report will put the headline first or bury it under tables.

Output from `/analyze-swap-curve`, a command in the LSEG Financial Analytics Plugin (partner-built, in the anthropics/financial-services GitHub repository), leads with a curve shape summary and key metrics, namely the 2s10s slope and the butterfly. Detailed tables come next, followed by a trade idea section. Across those parts the command presents a swap curve table with government overlay, curve metrics, a real rate decomposition and trade recommendations with DV01-neutral ratios. DV01 is the change in value for a one basis point move in rates, and the command extracts it at each tenor when it prices the curve. The officer can read the opening summary before the call and leave the tables for later.